After a workload identity federation rule is enabled for a workspace through the Claude API, the response describes the pairing. It identifies the rule in `federation_rule_id` and the workspace in `workspace_id`, gives the time of enablement as a date-time string in `created_at`, and carries the nullable fields `created_by_actor_id` and `workspace_name`. Its `type` is `"federation_rule_workspace"`. This response, returned by the Add Federation Rule Workspace endpoint, is a `FederationRuleWorkspace` object.